`"direct"` is the `allowed_callers` value that lets Claude itself call a tool on the Claude API, and `tool_choice` depends on it. When `tool_choice` names a tool whose `allowed_callers` lacks `"direct"`, such as one that lists only `code_execution_20260120`, the request is rejected with an HTTP 400 `invalid_request_error`. The rule concerns programmatic tool calling, in which Claude's code calls tools from a code execution container. `tool_choice` has no option for forcing that code to call a specific tool.